# Decision guide: can this RBAC Group be renamed through the Claude API?

Update RBAC Group, part of the Claude API's beta organization API, changes the name of an RBAC (role-based access control) Group. It is called as `POST /v1/organizations/rbac_groups/{rbac_group_id}`. Four questions settle whether it fits a given job.

**Is the organization a Claude Enterprise organization?**
If not, stop here. The RBAC Groups API, including the update endpoint, is limited to Claude Enterprise.

**Did an identity provider provision the group?**
Groups created that way carry the source type `"scim"`. The API cannot modify them, so a rename through this endpoint is not possible. A group with source type `"direct"` is the kind shown in Anthropic's example of a successful rename.

**Is the name the thing that needs to change?**
The endpoint updates the group's name, and `name` is its only body parameter. A group object also lists `role_ids`, but this request has no parameter for them.

**Does the new name have to differ from every other group's name?**
The API does not enforce uniqueness on `name`. Renaming a group to "Engineering" is allowed even when another group already has that name. A team that wants distinct names has to check for duplicates itself before sending the request.

| Situation | Does Update RBAC Group fit? |
|---|---|
| Organization is not on Claude Enterprise | No |
| Group has source type `"scim"` | No |
| Claude Enterprise, group is not `"scim"`, new name wanted | Yes |
| Same, but the name is already in use | Yes, and both groups will share it |